**Drafting a form from a website URL**

A draft of a booking form, a quote request form or an event registration form can begin with the address of the user's own site. The same starting point serves for lead capture, email signup, contact and demo forms, and a brand kit may be added, though it is optional. This way of working is what the Claude plugin marketplace listing describes for Automations.app's Form Design & Copy plugin.